Six platforms let a Claude application condense early turns and resend the latest ones verbatim, all with beta status: Microsoft Foundry, Claude Models on Google Cloud (Google managed), Claude Platform on AWS, Amazon Bedrock, Amazon Bedrock's `bedrock-runtime`, and the Claude API itself. One of them carries a specific instruction. On `bedrock-runtime`, calls go through the InvokeModel API and the beta name `compact-2026-09-04` is placed in the body of the request. The capability in question is keep-tail compaction.